**Identity verification in SEP-1036**

SEP-1036 (created 2025-07-22, Final) is the Model Context Protocol (MCP) proposal for URL mode elicitation, where a user completes an interaction at a URL outside the MCP client. It requires the MCP server to verify that the user completing a URL elicitation is the same user who initiated the request. That check must not rely on untrusted input from the client, such as user input. The proposal is a historical record, and the current MCP specification is authoritative.